Going 90+ days without a meeting is the mark of a cooling relationship that warrants a check-in, whereas a meeting logged recently means the relationship is active and context is available. Coordination with the account executive (AE) is needed when the CRM holds an open opportunity, since a deal is in progress. A champion changing jobs can cut either way, as risk or as opportunity. These make up the relationship signals in signals-guide.md, the interpretation guide of the Common Room plugin's account-research skill.